**Q: My script has always captured `ant` error messages from stdout. After upgrading the CLI, the variable comes back empty. Did errors stop printing?**

They still print, but the destination changed. From version 2.17.0 of the Anthropic CLI (`ant`), the error message of a failed request goes to stderr. Before that version it went to stdout, which is what your script relied on. The request's method, URL and status go to stderr on either side of that change.

Take this failing call to the beta agents command:

```sh
ant beta:agents retrieve --agent-id bogus --transform-error error.message -r
```

On `ant` 2.17.0 or later, look for the message on stderr alongside the method, URL and status. On an older release, the message alone appears on stdout.